# Telemetry destinations in the Claude API

The Claude API exports OpenTelemetry spans to places called telemetry destinations. The object type that represents one is `BetaTelemetryDestination`, and it brings together four pieces of configuration:

1. An OTLP/HTTP endpoint that receives the spans.
2. The request headers that accompany every delivery to that endpoint.
3. What the exported spans contain.
4. Which workspaces the destination covers.

## Ownership and routing

Destinations are owned at the organization level. Coverage is what connects them to workspaces: when a workspace produces spans, those spans are sent to each destination that is both enabled and covers that workspace. If two enabled destinations cover the same workspace, both receive its spans.

## Reading a destination

One endpoint, named Retrieve a Telemetry Destination and grouped with the beta organization endpoints of the API reference, reads a single destination:

`GET /v1/organizations/telemetry_destinations/{destination_id}`

The call reports the destination's configuration, its state, and the results of its most recent deliveries.

## Span settings and coverage in the response

Two nested objects in the example response deal with traces and with workspace coverage. The `traces` object holds four fields: `content_mode`, `enabled`, `endpoint_url`, and `max_content_bytes`. The `workspaces` object states the coverage. In the example they look like this, where `"endpoint_url"` is a placeholder value:

```json
{
  "traces": {
    "content_mode": "metadata_only",
    "enabled": true,
    "endpoint_url": "endpoint_url",
    "max_content_bytes": 0
  },
  "workspaces": {
    "type": "all"
  }
}
```

Here `content_mode` has the value `"metadata_only"`, and the workspace coverage has the type `"all"`.